**Q: We're thinking about AI tooling on my team. Did Rakuten simply bolt Claude Code onto the processes it already had?**

No. Anthropic's Rakuten case study says the company redesigned its development workflows around Claude Code's capabilities instead of retrofitting existing processes with AI.

Rakuten's engineers use Claude Code throughout the development lifecycle. They write unit tests with it, mock APIs, build components, fix bugs and generate documentation. Onboarding changed as well: new team members use Claude to understand complex codebases and architectural decisions, which the case study says dramatically accelerates their ability to contribute meaningfully to projects.